Priyanka, a backend developer at a logistics firm, has spent an hour in Claude Code explaining how her shipping-rate service is laid out, which modules are fragile and which approach she has ruled out. She wants to hand part of the work to a helper agent, but a helper that begins from nothing would know none of that.

Claude Code's answer is a forked subagent, which is a subagent started with this setting in the Agent tool input:

```
subagent_type: "fork"
```

A subagent started this way inherits the full conversation and that conversation's prompt cache instead of starting from a blank context. For Priyanka, this means the fork begins its work already knowing the service layout, the fragile modules and the rejected approach, because it starts with everything the conversation has covered.